Matching installation-setting changes on the Compliance API Activity Feed to plugins listed by the Claude Enterprise Plugins API requires the pair `name` and `marketplace_id`, because the plugin's `id` is not how this event identifies it. Both setting and removing an installation setting, which decides who can use an organization-owned plugin, trigger the event. Its name is `plugin_installation_preference_updated`.